**Q: I want plugin removal for Claude Tag to be 100% scripted, with no web UI. Achievable?**

Not in every case. The Claude Tag API (beta, Claude Enterprise organizations only) lets you list Bundles, read their plugins, and remove one, but two situations call for claude.ai.

Some Bundles can't be changed by the API. If it refuses one, remove the plugin from that Bundle in claude.ai.

Plugins can also be attached in places that listing and reading Bundles can miss. These include all of Slack, a Slack workspace, and a Slack channel where an admin or a member added the plugin. Remove it from those in claude.ai as well. A session that's already running might keep the plugin regardless.